**Is customer-owned storage an add-on to EFS that we can remove later?**

*I remember it being described as an extra.*

It's a requirement. Enterprise Frontier Safeguards (EFS, in beta) is Zero Data Retention for eligible organizations that use Claude's most capable models. Its Sealed Safety Data (prompts, responses and model reasoning, encrypted in Anthropic's format) is written to storage that you own. A workspace that stops using customer-owned storage leaves EFS.

The alternative, Anthropic-managed storage, isn't EFS, because Anthropic stores encrypted copies of that workspace's prompts and responses. If you do stop using a bucket, delete its storage destination if you can. If you can't, talk to your Anthropic account team before you remove Anthropic's access to the bucket.